**Q: Which IAM role for calling Claude on Claude Models on Google Cloud (Google managed)?**

The requirement is a permission, `aiplatform.endpoints.predict`. Whichever identity sends the requests must hold an IAM role that contains it. Agent Platform User, whose role ID is `roles/aiplatform.user`, is one role that does, so granting it meets the requirement. A different role is also fine if it includes `aiplatform.endpoints.predict`.

Make sure that the grant goes to the identity that actually makes the calls, meaning the one whose Google Cloud credentials your SDK client or cURL command presents. Google Cloud's "Enable partner models" page has the details.